**Q: `applyFlagSettings()` rejected on me. Did some of my values get applied? Did I lose what I set in previous calls?**

If it rejected because of a value that would make Claude Code discard its settings layer, the answer to both questions is no. Version 0.3.325 of the Claude Agent SDK for TypeScript changed `applyFlagSettings()` to reject in that case. The rejected call applies nothing, so none of its values take effect, including the valid ones passed alongside the bad one. The settings from earlier calls are kept. Your session therefore still has the settings that it had before the failed call. Catch the rejection, correct the offending value, and call `applyFlagSettings()` again with everything that you meant to apply.